**Choosing a video element by what it should show**

What a render slot has to display decides its type in the Zoom Meeting SDK for Windows Custom UI, and there are three choices. Letting a user check the local camera and set it up before joining calls for the preview element, `VideoRenderElement_PREVIEW`. Showing one particular participant calls for the normal element, `VideoRenderElement_NORMAL`. Following the person who is currently speaking is the job of the active speaker element, `VideoRenderElement_ACTIVE`. The partner-built Zoom plugin in the anthropics/knowledge-work-plugins repository documents all three.